Code that splits or decodes a paging value from Anthropic's Compliance API depends on an unstable internal format, and it will fail with no advance warning. The supported handling is to keep the string unmodified and pass it in the next request as `after_id`, `before_id`, or `page`. The reason is that cursors and page tokens are defined as opaque.